A security instructor wants a layout her students can copy so that a sandbox gateway, its sandboxes and her command-line tools all talk to each other on their Macs.

The openshell-policy project in Anthropic's claude-quickstarts repository has one for NVIDIA OpenShell 0.1.2 on Docker Desktop. Supervisor containers there dial the gateway on the Linux VM's loopback, so the project runs the gateway with host networking, set in `stack/openshell/docker-compose.yml`:

```yaml
network_mode: host
```

That puts the gateway on the VM's host network, where the supervisors find it but the Mac cannot. The tools therefore move into a container as well: the CLI, the prover that checks policies, and agentpolicy run in an ops container beside the gateway, through `scripts/ops`. Students work from that container instead of from macOS directly.